Section 9.4.3 of the FDA clinical protocol template, part of the clinical-trial-protocol skill in Anthropic's anthropics/healthcare repository, deals with multiple endpoints and analyses. If there is more than one primary endpoint or more than one analysis of a particular endpoint, the protocol should state the statistical adjustment used for Type I error criteria or give reasons why an adjustment was considered unnecessary. A closing note allows the statistical approach for endpoints with the same analytic issues to be described as a group.